A law student who asks "plan my bar prep", "schedule my studying", "build a study plan" or "how should I study for [X]" is asking for a long-range schedule. In the Law Student plugin of Anthropic's anthropics/claude-for-legal repository on GitHub, those requests are served by a skill that creates or revises such a plan for the bar or another exam. The result has phases, a day-by-day list of sessions and more weight on weak subjects, and it changes in response to the session history in `study-plan.yaml`. That skill is `study-plan`, run as `/law-student:study-plan`.